**Q: Each document in the fraud-detection skill's state policy configs has a `detector` field. What am I supposed to put in it?**

Put in the ID, or several IDs, of the detectors that the document would inform. Detectors are the deterministic checks that the fraud-detection skill of Anthropic's healthcare plugin (anthropics/healthcare) runs over claims; the skill's README counts 22 of them. `state-policy/CRAWL.md`, the instructions for the state Medicaid policy crawl, calls the identifiers D-ids and lists seven for tagging: D4, D15, D16, D19, D20, D23 and D3. The field belongs to each entry in the `docs` array of a `<state>.json` config, which has this shape:

```
docs:[{title, detector, url, pp}]
```